Engineering lead Sunita has many contributors editing her repository's Claude Code slash commands. She wants every change checked on the server, including for unfinished notes left in the prompts.

For continuous testing, the testing-strategies reference of the command-development skill (plugin-dev plugin, anthropics/claude-plugins-official) gives a GitHub Actions workflow, `.github/workflows/test-commands.yml`. It runs on `push` and `pull_request` on `ubuntu-latest`:

```yaml
name: Test Commands

on: [push, pull_request]

jobs:
  test:
    runs-on: ubuntu-latest
    steps:
      - uses: actions/checkout@v2

      - name: Validate command structure
        run: |
          for cmd in .claude/commands/*.md; do
            echo "Testing: $cmd"
            ./scripts/validate-command.sh "$cmd"
          done

      - name: Validate frontmatter
        run: |
          for cmd in .claude/commands/*.md; do
            ./scripts/validate-frontmatter.sh "$cmd"
          done

      - name: Check for TODOs
        run: |
          if grep -r "TODO" .claude/commands/; then
            echo "ERROR: TODOs found in commands"
            exit 1
          fi
```

The two scripts check each command file's structure and its frontmatter fields. The last step fails the run if `grep` finds any TODO in the commands folder.